Grace hosts a company-wide social channel that is shared across several workspaces in her employer's Slack Enterprise Grid. People keep pulling Claude into trivia threads, and she wants it gone from this one channel while colleagues keep using it everywhere else.

Removing Claude Tag from the channel does that. Grace runs this command in the channel:

```
/remove @Claude
```

It takes Claude out of that one channel. This is the control to use because, in a channel shared across Enterprise Grid workspaces, a workspace's or channel's enable switch and a blocked channel pattern can't be relied on to stop Claude for everyone.

The removal isn't a lock. A member can add Claude back, so if Claude reappears, Grace can run `/remove @Claude` again.